# Choosing how to unblock other accounts in Claude Desktop

An organization that uses the Enterprise Admin Console can keep personal accounts and other organizations' accounts out of Claude Desktop with the **Block other accounts after a member signs in** switch. When that block becomes too tight, an administrator can make an exception for one organization or lift the block itself. The console controls sit under **Desktop sign-in** in **Organization settings > Desktop 3P > Connection**. The switch and the **Allowed organizations** row appear there only if your organization has ever turned the switch on or already has a saved list.

**Do you want to admit one more organization and keep everyone else out?** In the **Allowed organizations** row, click **Edit list**. Put the other organization's ID on a line of its own beneath your organization's ID, then click **Save**. If the block happens to be off, save the list first and turn the block on afterward.

**Do you want the block gone everywhere?** Turn the switch off. If you also plan to remove users from your organization, wait until their devices have picked up the change. The device of a removed user can't receive it.

**Does only one device need to be freed?** This route happens at the device, not in the console. The person there signs out of your organization, quits Claude Desktop, and deletes `saved-org-lock.json` from the app's application data directory. The fix lasts only until someone signs in to your organization on that device while the switch is still on, at which point the block comes back.

On a device that has the `forceLoginOrgUUID` key from device management, the key's value applies instead of the switch and the list.